**Q: I've practiced long enough to be wary of assuming a tool handles conflicts or retention. My understanding is that the regulatory-legal plugin's matter-workspace skill does neither. True?**

True. The matter-workspace skill in the regulatory-legal plugin (anthropics/claude-for-legal) does not run a conflicts check. It treats conflicts as the job of the practitioner or firm, and its intake interview for a new matter captures only what the user declares.

Retention is not enforced either. Closing a matter with `/regulatory-legal:matter-workspace close <slug>` archives it by moving its folder to `matters/_archived/<slug>/` and deletes nothing. The skill puts retention policy out of scope.